**Q: I want to create an agent programmatically with Managed Agents. What URL do I hit, and do I need anything special turned on?**

Send a `POST` request to `/v1/agents`, the Create Agent endpoint of Managed Agents in the Claude API. The endpoint is in beta, so every request must carry the value `managed-agents-2026-04-01` in the `anthropic-beta` header:

```
POST /v1/agents
anthropic-beta: managed-agents-2026-04-01
```

The `anthropic-beta` header takes an array of beta names and is marked optional in the header list, but for this endpoint the Managed Agents value is mandatory. The agent's settings, such as its `model` and `name`, go in the request body.